**I just opened the waypoints folder from an asset-comps run and there are a few different files. What is each one for?**

Four waypoint files are defined by the asset-comps skill in Anthropic's anthropics/life-sciences repository. Waypoint files are the skill's resumable state, and three of the four correspond to a numbered phase:

- `progress.json` handles loop control.
- `enumeration.json` belongs to Phase 1 and lists all competitors found.
- `findings.json` belongs to Phase 2 and holds the accumulated research findings.
- `competitive_map.md` belongs to Phase 3 and is the final output.

The first three are JSON files with defined schemas. The last one is Markdown, and its structure is specified in a separate file, `references/03-synthesis.md`.